**How do I get page 2 of effective spend limits? `page=2`?**

No, `page` takes a cursor rather than a page number. Each response from the Claude API's `GET /v1/organizations/spend_limits/effective` (List Effective Spend Limits, a beta endpoint for Claude Enterprise organizations only) includes a `next_page` field, which is either a string or null. When it holds a string, send that value back as the `page` query parameter on your next request.

```bash
curl -G https://api.anthropic.com/v1/organizations/spend_limits/effective \
    --data-urlencode "page=$NEXT_PAGE" \
    -H 'anthropic-version: 2026-10-21' \
    -H "Authorization: Bearer $ANTHROPIC_API_KEY"
```

Here `$NEXT_PAGE` is the `next_page` string from the prior response. The cursor is opaque, so pass it along unchanged and don't try to parse or construct one yourself.